**`ANTHROPIC_IDENTITY_TOKEN` and its companion variables**

`ANTHROPIC_IDENTITY_TOKEN` holds an OIDC JWT issued by the host's identity provider. The setup component for MCP tunnels on Claude Platform (research preview) receives it for Workload Identity Federation, together with `ANTHROPIC_FEDERATION_RULE_ID` and `ANTHROPIC_ORGANIZATION_ID`.

```bash
export ANTHROPIC_FEDERATION_RULE_ID=fdrl_...
export ANTHROPIC_ORGANIZATION_ID=00000000-0000-0000-0000-000000000000
```

When minting the JWT, request the audience that the federation rule specifies, because the two have to match. The steps for registering the issuer and minting the token depend on the provider.